Environment variables are the stricter of the two routes that the Claude for Manufacturing plugin offers for storing a commercial rate, and they win whenever they are set. A value held this way is available to the running session and is not a file in the repository. The plugin uses the same mechanism elsewhere: `.mcp.json` uses it for a connector's settings, such as `${FUSION_MCP_PORT}`, and a custom connector uses it for its credentials.